**Q: What's the minimum each developer's laptop needs so Claude Code goes through our LLM gateway? And do we have to push it centrally?**

Each machine needs two things: the gateway address and a credential. For most rollouts that means `ANTHROPIC_BASE_URL`, which sends Claude Code's model requests to the gateway, plus the credential. Other variables are conditional on how your gateway is set up. `ANTHROPIC_BASE_URL` belongs in every rollout unless you use a provider-specific base URL such as `ANTHROPIC_BEDROCK_BASE_URL`.

Central delivery is optional. You can distribute the configuration through managed settings, which administrators push to machines by means such as MDM, or hand developers the values to set on their own. The set of variables is identical on both paths.